Requests per minute (RPM) limits on the Claude API depend on the model group and the usage tier:

| Model groups | Start | Build | Scale |
| --- | --- | --- | --- |
| Claude Fable 5.2, Fable 5.1/5, Opus 5.6/5.5, Sonnet 5.6/5.5, Haiku 5.5 | 4,000 | 10,000 | 13,000 |
| Claude Opus 5, Opus 4.x, Sonnet 5, Sonnet 4.6, Haiku 4.5 | 1,000 | 5,000 | 10,000 |

Each listed group gets the amount for itself, and models joined by a slash share one allowance.